**Q: I'm a data manager. Who raises and closes queries in the clinical-trial-protocol skill's process, and when does the database lock?**

In Section 10.9 of Anthropic's clinical-trial-protocol skill, from the anthropics/healthcare repository, queries come from two places. The system generates automated queries for missing or inconsistent data, and the monitor generates manual queries during monitoring visits. The site responds by correcting the data or providing an explanation. After review, either the monitor or the data manager closes the query.

The sponsor's data management team designs the database, which goes through user acceptance testing before go-live. It is locked for analysis after all queries are resolved and monitoring is complete.